`calculations.csv` is the file Claude writes at the end of Phase 6 of `earnings-preview-single`, a skill in the S&P Global plugin in anthropics/financial-services. Saved as `/tmp/earnings-preview/calculations.csv`, it holds all derived values in five columns: ticker, metric, value, formula and components. The skill calls it "the single source of truth for all numbers in the report."

```
ticker,metric,value,formula,components
D,gross_margin_Q3_2025,32.5%,gross_profit/revenue,"gross_profit=1238100000,revenue=3810000000"
```